After about 1 hour of rereading a plugin version with no scan result, or whatever cutoff the developer has chosen, the next move depends on the plugin's past. A plugin with a `pass` or `warn` scan on any version should be checked again later. A plugin that has never earned either result should get a new scan at the cutoff. This rule ends the checking loop for the Claude Plugins API content scan reason `scan_unavailable` (hyphenated under the `ce-plugins-2026-09-01` beta).